The Sonnet 5 generation, meaning Claude Sonnet 5.6, Claude Sonnet 5.5 and Claude Sonnet 5, carries a batch price of $1 / MTok for input and $5 / MTok for output on the Message Batches API. MTok stands for one million tokens. Claude Sonnet 4.6 is listed higher, at $1.50 / MTok input and $7.50 / MTok output, so the newer three are one third cheaper on both sides.